Rosa, a cloud administrator at a logistics firm, asked Claude in Slack to read shipment data from AWS. Claude answered `injection failed` with HTTP 502. Her team had connected an AWS role through Claude Tag's federated agent access, where Claude presents an identity token to AWS Security Token Service (STS) in exchange for credentials.

CloudTrail is where Rosa should look. An `AssumeRoleWithWebIdentity` event for the role, carrying an error code, means that STS declined to issue credentials for Claude's token. The fault lies in the trust relationship between the role and Anthropic's issuer, and the code points to the setting involved.

Sometimes the reason says that the sign-in was refused and yet no event appears. In that case Rosa reviews the settings behind both codes: the IAM OIDC identity provider for `InvalidIdentityToken`, and the role's trust policy for `AccessDenied`.